**Access level of a Claude Tag team connection**

A team connection in Claude Tag, meaning a team tool linked to a channel, is open to anyone in that channel at the access level set for Claude's account in the tool. Take an issue tracker as an example. When Claude's account can make changes there, any channel member can ask Claude to update a ticket. When the account can only read, Claude can look tickets up but cannot change them.